The ideal customer interaction is an outline that a developer writes before building a support chatbot with Claude. It defines how and when customers are expected to interact with Claude, and it helps determine the technical requirements of the solution. Writing the actual words of the exchange can be useful too, since doing so gives a sense of the tone, response length, and level of detail that Claude should have.